List Plugin Marketplaces is an endpoint of the Claude API that returns the plugin marketplaces Plugins live in. It is called with the GET method on this path:

```
GET /v1/organizations/plugin_marketplaces
```

The results are ordered newest first. Two kinds of marketplace appear in the list: those that are the organization's own, and the personal marketplaces of the organization's members.